A specialty coffee importer buys from about 600 farms. The developer of its sourcing agent on Claude Managed Agents planned one ever-growing document called "all farms", covering harvest months, cupping scores and shipping quirks.

That layout works against the limits of a memory store, the beta feature that keeps text documents across sessions. Each document in a store, called a memory, is capped at 100 kB, roughly 25k tokens. A store holds at most 10,000 memories. The advised structure is many small, focused files instead of a few large ones.

One memory per farm fits easily, using 600 of the 10,000 slots. In Python:

```python
client.beta.memory_stores.memories.create(
    store.id,
    path="/farm_la_esperanza.md",
    content="Harvest runs January to March. Ships in 30 kg bags.",
)
```

Here `store.id` is the ID of the importer's memory store.